Permission to use Enterprise Frontier Safeguards (EFS) for a customer who applied to Anthropic is conditional, and the condition has to keep holding after onboarding. When EFS is to end, the platform does it by moving the customer's Claude API traffic. Until then, it continues to retrieve the customer's user profile on Claude Platform and confirms that `active` is still the status of `human_review_exemption`, `cmek` and `storage`.